A caterer is ready to let Claude help with her event-planning apps, but she is nervous. She doesn't want to approve every harmless lookup, and she certainly doesn't want a finished app altered or removed without her say.

The Caffeine connector for Claude, which links Claude to the Caffeine AI app builder, separates these two kinds of action. Read-only actions run seamlessly. Anything that creates, changes, or deletes a project always asks first. In practice, a request that only looks at her projects goes straight through, while a request to start a new one, modify an existing one or delete an old one stops for her approval. There is also one prerequisite: the connector requires a caffeine.ai account, so she needs to have one before using it.